# Design note: compaction-aware caching in a Claude Code gateway

**Background.** Compaction is the step in which Claude Code summarizes a conversation. Afterwards the earlier conversation prefix is no longer used. Three gateway hint headers (per-request routing facts, Claude Code v2.1.273 or later) let an LLM gateway follow this. At a custom base URL they require `CLAUDE_CODE_GATEWAY_HINT_HEADERS=1`.

**Classifying traffic.** `x-claude-code-request-class` accompanies every request while hints are on. The summarization request that compacts a conversation has class `compaction`. The remaining classes are `main` (main-conversation turns), `subagent` (subagent turns), `workflow` (agents inside a workflow), and `auxiliary` (side requests like session titles, classifiers, and summaries).

**Recording the trigger.** The summarizing request carries `x-claude-code-compaction`, whose value explains why it happened:

* `auto`: the conversation neared the auto-compact window, or an interactive terminal session compacted while idle
* `manual`: `/compact` was run
* `reactive`: the API rejected a request as too long

No other request has this header. That includes a request that writes a summary in the background ahead of a compaction, so the gateway cannot spot such background summaries by looking for it.

**Evicting the cache.** The eviction signal is `x-claude-code-context-compacted`. Claude Code sends it exactly once, on the first main-conversation request following a compaction, and its value is again `auto`, `manual`, or `reactive`. On seeing it, the gateway can drop any cache keyed on the conversation prefix that preceded this request.

**Decision.** Use `x-claude-code-compaction` to count compactions by trigger, and use `x-claude-code-context-compacted` to release prefix-keyed cache entries.